**Q: Am I right that the section on facts that hurt us is laid out the same way as the one on helpful facts, just with a different aim?**

Yes. In the outline template of the `/deposition-prep` skill, part of the litigation-legal plugin in Anthropic's claude-for-legal repository, section III (a bad-fact topic) is marked "[Same structure]". It reuses the good-fact layout of a goal, a document list and a question sequence. The goal is what changes. A good-fact section tries to establish a fact for summary judgment or trial, while a bad-fact section seeks the witness's explanation of the damaging fact on the deposing side's terms, before the witness is prepped for trial:

```markdown
**Goal:** Get the witness's explanation of [bad fact] on our terms before they're prepped for trial.
```